Zainab is editing a plugin on her laptop and wants to try it in Claude Code before publishing. Her habit so far has been to push each change to the team's catalog and reinstall, which is slow.

The `--plugin-dir` flag of Claude Code suits this job: it loads a plugin from a local directory for one session. Zainab points the flag at her working folder when she starts Claude Code, and the load applies to that session alone.

Her organization's policy can get in the way. Managed settings, the policy that administrators deliver to every machine, name plugins under `enabledPlugins`, and a managed entry overrides a same-name `--plugin-dir` copy from another source. If Zainab's local plugin is called `code-formatter` and the managed `enabledPlugins` includes `code-formatter@your-marketplace`, the names conflict, and she should not assume that her local copy is the one in effect.